# Admin checklist: turning on Claude Science in Claude

Claude Science (beta) now lives in Claude, so Team and Enterprise admins no longer manage a separate app. Use this list once it's available for your organization.

**Before you start**

- Review your Claude settings, since some settings from the standalone app don't carry over.
- Expect that some features, like searching scientific databases and connecting to remote compute, may not be available for your organization.
- With zero data retention for Claude Code, separate steps replace items 1 and 2. With HIPAA compliance enabled, start with the steps for HIPAA organizations.

**Steps**

1. If **Chat and Cowork unified** is off, decide who should get it, because turning it on gives it to every User, Admin, and Owner. In **Organization settings > Capabilities**, confirm that **Cloud code execution and file creation** is on, then turn it on. Uncheck any listed custom roles that shouldn't get it.
2. In **Organization settings > Claude Science**, select **Set up**. Having the standalone app turned on doesn't do this for you. Network access here covers the whole organization and usually starts on.
3. If you see **Allow members to add previous Claude Science app work**, make sure it's on. On Enterprise, also turn on **Add previous Claude Science app work**, if shown, for the custom roles that need it in **Organization settings > Roles**. HIPAA organizations can't add work after March 31, 2027.
4. On Enterprise, **Only certain groups** starts selected if you limited the app by role. Keeping it adds no connectors, and no plugins turn on until you add groups at the end of set-up. Later, use **Set access** next to each set of plugins in **Organization settings > Claude Science**.